**Q: I'm on Rust and can't find the thread helper my Python colleagues use. Are message threads unavailable to me?**

You can use them, but you manage them yourself. The Rust SDK for the Claude API includes the `thread` request parameter and has no thread helper. Message threads are a beta Messages API feature that stores the conversation briefly so later requests carry only new messages.

Your code therefore does the helper's jobs. Send the `message-threads-2026-08-12` beta header on every request, mark the first request `"thread": {"type": "create"}`, and follow with `"type": "continue"` plus `previous_message_id`, omitting `system` and `tools`. Keep the full conversation so you can replay it in a new create request after `thread_not_found`.